**Two steps before running one session's tools**

With a self-hosted Claude Managed Agents (beta) work item already claimed, only the tool calls remain, and your code prepares the tools. Step one is creating the `AgentToolContext`, which defines the working directory and path policy. Step two is turning it into a list with `beta_agent_toolset_20260401(env)` in Python, `betaAgentToolset20260401(ctx)` in TypeScript or `agenttoolset.BetaAgentToolset20260401(env)` in Go. That list goes in as `tools` (Go: `Tools`) to the session tool runner, `client.beta.sessions.events.tool_runner()` (TypeScript: `client.beta.sessions.events.toolRunner()`; Go: `client.Beta.Sessions.Events.NewToolRunner()`).